Half of all "the ads stopped working" panics are nothing more than normal variance, by the claim of Anthropic's guidance for small business advertising. Results in a small account move sharply between one week and the next, and an owner who reacts to the swing wipes out the platform's learning and ends up with poorer performance. For that reason, two weeks of data should not be treated as a trend, says the ad-manager skill in the Small Business plugin.